**Who retries a failed Claude API request in Rust?**

When a request to the Claude API fails in a Rust program, the developer doesn't have to write the retry in order to get one. That job is already done by the client library: Anthropic's Rust SDK, published as the `anthropic` crate and currently in beta, retries failed requests on its own. What remains for the program is handling any `Err` that the call returns, such as a `CallError::Api` or a `CallError::Timeout`.